A warehouse inventory assistant must run Claude Opus 5 with thinking disabled. Two glitches show up occasionally: a stock lookup is written into the reply as text and never runs, and internal XML tags reach the worker's screen. The developer is about to write a separate set of rules for each.

Keeping thinking on at lower effort is the primary mitigation. For integrations that must keep it disabled, one combined instruction mitigates both artifacts:

```text
When you use a tool, you may say a brief sentence first. If no tool can express what the user asked for, say so instead of guessing. Do not include internal or system XML tags in your response.
```

The first sentence gives Claude Opus 5 explicit permission to speak before a tool call. The second offers an alternative to forcing a call when no tool fits. The third is a general rule against internal tags.